An agent that needs a package beyond the common languages, databases, and utilities can still run without a host of your own. You name the extra packages to install and set the network rules, and Anthropic's infrastructure supplies a fresh Linux container, isolated and dedicated to a single session, with the common tooling preinstalled. This arrangement is the cloud environment of Claude Managed Agents (beta).